A measurement budget in Claude API latency work pays for the timed runs and nothing more. It does not say how much each task may cost once a change is adopted; that is a separate cost limit per task. If the developer has not named such a limit or said "speed at any price", the limit is no extra cost. A change that raises the cost stays a proposal with its price attached until the developer chooses a limit that covers it.